**Q: I've been putting off rotating our MCP tunnel token because I assumed it kicks every live connection off immediately. Do I need to schedule downtime?**

That assumption is wrong. Rotating with the Admin API endpoint `POST /v1/organizations/tunnels/{tunnel_id}/rotate_token` leaves established connections intact. The old token stops being accepted only for new connections.

The thing to plan for is restarts. Any connector that restarts after the rotation has to use the new token, since the previous one is no longer valid for connecting. Take the fresh value from the rotation response and give it to your connectors before their next restart. Note also that this endpoint is deprecated in favor of `/v1/tunnels` on the Claude API and will be removed after a migration window.